Every Friday, a research assistant named Omar tidies up after his lab's bulk text-classification runs. He wants a script that shows which bulk jobs exist, collects the answers from one of them, and then removes that job.

Three beta message batches methods in the Anthropic TypeScript SDK match those steps, and each has its own return type:

```ts
client.beta.messages.batches.list({ ...params });
// GET /v1/messages/batches -> BetaMessageBatchesPage

client.beta.messages.batches.results(messageBatchID, { ...params });
// GET /v1/messages/batches/{message_batch_id}/results
// -> BetaMessageBatchIndividualResponse

client.beta.messages.batches.delete(messageBatchID, { ...params });
// DELETE /v1/messages/batches/{message_batch_id}
// -> BetaDeletedMessageBatch
```

`list` needs no ID, while `results` and `delete` take the batch ID as their first argument. Omar should type the outcome of `delete` as `BetaDeletedMessageBatch`, not `BetaMessageBatch`. All three live under the beta namespace `client.beta.messages.batches`.